`docker compose up -d` starts the MCP tunnel stack for Claude Platform (research preview), and it is also the final step on each additional host in a multi-VM deployment. Two things come before it on every VM: a copy of the `mcp-tunnel/` directory and a value for `TUNNEL_TOKEN`. All replicas work with the same tunnel token and the same certificates. A replica of a programmatic-access install (the flow that uses Workload Identity Federation) is brought up like this:

```bash
cd mcp-tunnel
export TUNNEL_TOKEN=$(sudo cat data/tunnel-token)
docker compose up -d
```